A product owner at a travel booking company heard in standup that "twelve is nearly done." He knows that round of hand testing only by the short label his team says aloud, and he wonders whether he has to dig up some long system identifier before asking Claude about it.

He doesn't. In TestDino's manual-run tools, the `runId` parameter, which identifies a manual run, accepts either an internal ID or a counter-style ID such as `RUN-12`. The testdino-manual-runs skill in the TestDino plugin lists this among its important details, and its sample requests use the short form directly:

```text
show all test cases in run RUN-12
```

Both forms are valid values for `runId`, so a teammate who has only the internal ID at hand can supply that instead of the counter-style label.